**The 401 and `scopes_supported` disagree. Which one wins?**

*Our tunneled MCP server's `401` names `docs:read`, while its protected-resource document lists `docs:read` and `docs:write`. We use dynamic client registration in Claude Enterprise. I assumed Claude merges them.*

It doesn't merge them. Claude registers the scopes that the MCP server's `401` response names. The `scopes_supported` list in the protected-resource document is only the fallback, used when the `401` names none. In your case, Claude registers `docs:read`.

This matters for **Requested scopes** in **Tunnel OAuth configuration**, the connector setting that holds the OAuth values for an MCP tunnel. Each scope in that field has to be among the registered ones, and `docs:write` isn't. To request it, use your own OAuth client, and leave **Registration endpoint** blank.